**Admin and user roles in the built-in browser for Claude Desktop on 3P**

Anthropic's Claude changelog entry of Sep 17, 2026 made a built-in browser available for Cowork and Code sessions in Claude Desktop on third-party (3P), the form of the app that sends model inference through an organization-configured provider. Getting from an installed app to Claude working on a signed-in page takes one action from an admin and another from the person using the app.

| | Admin | Person using the app |
|---|---|---|
| Action | Turns the built-in browser on | Approves a site |
| How | Sets `builtinBrowserEnabled` to `true` in the managed configuration and restarts Claude Desktop, or uses the Enterprise Admin Console if the app is managed there | Signs in to sites in the Browser pane and approves a site |
| Result | The browser becomes available in Cowork and Code sessions | The person can work with Claude on that site's pages |

The admin's step has two possible paths. One is the managed configuration setting followed by a restart; the other is the Enterprise Admin Console, which applies when the organization manages the app in that console.

The person's step concerns a particular site. Once someone has approved a site, that person can work with Claude on its pages in the form they appear to that person, and pages behind their sign-in are included.